**`/code-review` in Claude Code 2.1.328**

`/code-review`, Claude Code's review command, changed in version 2.1.328. On most models it reports only bugs and CLAUDE.md violations, and users are directed to run `/simplify` for reuse, simplification and efficiency cleanups. Also on most models, it marks each finding Important, Pre-existing or Nit. Each summary ends with a suggested fix, and the list for a clean review reads "Code review found no issues."